Noor's reporting script looked for `country` at the top level of each user profile returned by the Claude API and found nothing. She needs to know where the nested values live.

In the example response of the List User Profiles endpoint, `GET /v1/user_profiles`, these values sit inside two objects on each profile:

```json
{
  "external_user_details": {
    "account_status": "active",
    "country": "US",
    "email_hash": null,
    "entity_type": "business",
    "name_hash": null,
    "onboarded_at": "2024-11-02T08:15:00Z",
    "reference_id": "user_12345"
  },
  "programs": {
    "cyber": {
      "requirements": null,
      "status": "active",
      "tiers": {}
    },
    "efs": null
  }
}
```

`country` belongs to `external_user_details`, alongside `account_status`, `email_hash`, `entity_type`, `name_hash`, `onboarded_at` and `reference_id`. The `programs` object contains `cyber`, which has `requirements`, `status` and `tiers`, and `efs`. Several values are `null` in the example (`email_hash`, `name_hash`, `requirements` and `efs`), so Noor's script should be ready to handle nulls.